# Case Note: An Apple App Store Subscriber and the Claude Team Plan

Daniel signed up for Claude Max through the Apple App Store using his work email. He now wants the Claude Team plan, and he wants it to be the only Claude plan he uses.

**The constraint.** In an in-place upgrade, an existing organization becomes the Team organization and the individual subscription is cancelled automatically. Apple doesn't permit third-party cancellation of App Store subscriptions, so the process differs for Pro and Max subscribers who signed up there. Their default result is a new, separate Team organization.

**Route 1: wait, then upgrade in place.** Daniel cancels his iOS subscription first, waits until the billing period ends, and upgrades after that.

**Route 2: upgrade now and hold two accounts.** Daniel accepts the default and has a personal account alongside a Team organization. He switches between them by clicking his initials or name in the lower left corner and choosing the account he wants to open. Separate accounts don't share data, so a chat in his personal account isn't shared with the Team organization.

To end up with the Team plan alone after upgrading separately, Daniel has two further tasks:

1. Cancel the paid individual subscription.
2. Delete the individual Claude account.

**The comparison.** Both routes have Daniel cancel the App Store subscription himself. Route 1 delays the Team upgrade until the billing period is over. Route 2 creates the Team organization without that wait, and adds the deletion of his individual account at the end.